**Q: I just installed the learning-output-style plugin and can't find anything to configure. Am I right that it simply turns itself on each session?**

Yes. Once installed, Anthropic's learning-output-style plugin activates automatically at the start of every session, and no additional configuration is needed. It works through a SessionStart hook, which injects additional context into every session as it begins. That injected context instructs Claude to adopt an interactive teaching approach in which you actively participate by writing key parts of the code. The README warns that these added instructions have a token cost, so install the plugin only if you accept that along with the interactive style.